**Q: Groups in Claude Enterprise are basically just labels, right? I figured I could remap our identity provider groups to different roles anytime.**

They carry far more weight than labels. Most Claude Enterprise controls attach to groups, which is why group structure is one of the four settings that are hard to undo in a rollout. If you change a live IdP-group-to-role mapping (the link between a group in your identity provider and a role), access shifts for every member that mapping covers. Groups are defined in Structure & Identity, the first rollout decision, and later ones such as Access and Spend build on them, so design them carefully before going live.